Timeouts and service outages share one error code in the Claude API's tool search tool, since both mean that the search couldn't run. The failure is delivered in an HTTP 200 body, inside the `tool_search_tool_result` block. Although the API's list of codes includes `execution_time_exceeded`, tool search never sends that value, even for a search that timed out. The `error_code` to match for either situation is `unavailable`.